**Meeting minutes: covering the Security posture page in claude.ai while the Owner is on leave**

*Present:* Ines (Owner), Tomasz (role type **Custom**), Adaeze (Primary owner).

*Item 1. Who attests next month?* Ines does not want to make Tomasz an Owner for four weeks of cover. Agreed that a custom role will carry **Can manage**, a setting in the **Security posture** row on the role's **Admin permissions** tab. With it Tomasz can see the page, attest on it and clear attestations. He can also read each comment the page displays to an Owner, and replace or delete comments, including ones Ines saved.

Adaeze asked whether Dan could be the backup through the same role. Dan's role type on the Members page is **Admin**, and custom roles grant page access only to members whose role type is **Custom**, so the role would give him nothing here.

*Item 2. Clearing.* Ines reminded everyone that a clear removes the attestation's comment with no undo, and that this holds for Tomasz exactly as it does for her, for Adaeze, or for anyone whose custom role has **Owner access**.

*Item 3. What if the page is off?* Tomasz cannot turn the page off or on, since that is reserved for an **Owner**, a **Primary owner** or a custom role with **Owner access**. If it is off, he will find no **Turn on** button, only a notice to ask an organization owner. Adaeze pointed out that she will have the button as Primary owner, even though the notice does not name her role. Until the page is turned on, the Compliance API's Security posture endpoint returns 404 for the organization.

*Actions.* Ines sets up the role and assigns it to Tomasz's group. Tomasz contacts Adaeze if the page is off.